# Decision Guide: Questions to Ask Before Proposing an AI Project to a Portfolio Company

The questions below come from guidance that the `ai-readiness` skill gives Claude. That skill, titled Portfolio AI Readiness, is part of the private-equity plugin in Anthropic's financial-services repository on GitHub, and it ranks AI opportunities across a firm's portfolio companies.

**1. How long until exit?** The skill says the hold period drives urgency.

| Time to exit | What the skill advises |
|---|---|
| 3 years | The company can afford a foundational data project. |
| 12 months | The company needs something that shows up in the LTM EBITDA for the CIM; if the project won't, skip it. |

Here LTM EBITDA means earnings before interest, taxes, depreciation and amortization for the last twelve months, and CIM means the confidential information memorandum shown to prospective buyers.

**2. Has management already tried this?** If an earlier attempt didn't stick, the skill treats that outcome as information, in the words "Failed pilots are signal." Claude's next step is to find out the reason, and it should do so before proposing the same thing again.

**3. Can the company buy the tool?** When it can, the skill prefers that route, since its rule is off-the-shelf first. Claude is told to favor tools the company can buy and deploy. The stated reason is that custom builds are slow, expensive and fragile for companies without engineering depth.